# Review of a lab's plan for handling an API key in Claude Science

A researcher using Claude Science (beta) has connected a lab server as their own compute, which means Claude can run code on it. Their plan reads:

> Claude didn't use the API key that I saved in Settings > Capabilities > Credentials. I'll put a full-access key in a text file on the server, or paste it into the chat if that's quicker.

**Comment 1: try the saved key in a different chat.** When Claude skips a saved key, the fix is a fresh chat that is not shared, not connected to your own compute, and not in the new version of projects (beta). A chat attached to the lab server fails the second condition. Also look for **Needs update** beside the site in **Credentials**, which means you should save the key again.

**Comment 2: a rejection is a separate problem.** If the site receives the key and turns it down, the key may be expired or may lack permission for the request. **Replace key** accepts a new one.

**Comment 3: check for a connector first.** A connector is preferable when the service offers one, since no key ends up where code can read it.

**Comment 4: drop the paste.** A key never goes into the chat.

**Comment 5: the file is a last resort.** Claude can use a key stored in a file on your own compute when there's no connector and you accept the risk. It asks before doing so, then tells you how to save the key. The approach isn't recommended, because whatever code can open the file, including a malicious package, could forward the key to any reachable site. Swap the full-access key for one that has limited access and can be revoked.